When a person on a self-hosted Claude Managed Agents server can reach their own uploads but not a file that a colleague uploaded, their role may explain it. A file that is neither their upload nor part of a session they can read is out of their reach. In the preview Files API, this restricted access applies to the `developer` role and the `user` role alike.